# Worked example: recovering a project and a figure's script in Claude Science

Priya has a Max plan and used the standalone Claude Science desktop app on a lab server. The app has closed, and Claude Science (beta) is now something she turns on in Claude.

**The plugin doesn't show up.** She turns on Claude Science in a browser at claude.ai/science, then opens the Claude desktop app and can't find it. Selecting **View > Reload** is the step to take after turning it on in a browser. Had that failed, she would have checked that she was signed in to the account she wanted and looked in **Settings > Capabilities > Claude Science**, a path for Pro, Max, and Ultra plans in the desktop app.

**One project is absent.** Her protein project was never added, so it's still on the lab server where she used the app. It appears in Claude only after she adds it at claude.ai/move-claude-science.

**A figure has no code.** Another project, added on December 10, 2026, has a figure whose code Claude can't find. Work added on or before December 16, 2026 may have figures with missing scripts. She hasn't shared, upgraded, or archived the project since then, so the scripts can still be added. She does the following:

1. Quits the Claude Science app.
2. Reloads claude.ai/move-claude-science.
3. Adds her work again.
4. Starts a new chat in the project.
5. Asks Claude to use the figure's saved script in "How this was made - more.txt".